A problem-set editor has several candidate proofs for one olympiad problem, each already checked once. She must pick one and decide how many further opinions settle the matter.

Step 5 of the math-olympiad skill (math-olympiad plugin, `anthropics/claude-plugins-official`) ranks the solutions by verdict and by verifier confidence, then takes the top one. Up to 5 fresh verifier agents, each a separate agent attacking the proof, vote on it. The thresholds are asymmetric: confirming takes 4 verdicts of HOLDS, and refuting takes 2 verdicts of HOLE FOUND. The skill explains the imbalance this way: one flaky verifier shouldn't kill a correct proof, but two independent dissents are a real signal. A proof can therefore be confirmed 4-1, while two objections refute it.